A build job for a language-flashcard app should act as one machine identity, inside one workspace, with developer-level access that lasts ten minutes. Its developer already knows which GitHub jobs qualify and now has to spell out what they receive.

That goes in a federation rule, part of workload identity federation in the Claude Platform Admin API. These arguments to Python's `client.beta.organization.federation.rules.create` sit beside `name`, `issuer_id` and `match`:

```python
target={"type": "service_account", "service_account_id": sa.id},
workspace_id="wrkspc_...",
oauth_scope="workspace:developer",
token_lifetime_seconds=600,
```

`target` names the service account, where `sa` is the object returned when it was created. The other three set the workspace, the scope and the token's lifetime. Token exchange works only if the service account is in the rule's workspace: it is already in the Default Workspace, and `service_accounts.workspaces.add` places it in any other. Creating the rule requires an `org:admin` OAuth token.